**The xlsx-author skill**

`xlsx-author` is a skill in the Valuation Reviewer plugin, which is listed in the Claude marketplace on claude.com. It produces a .xlsx file, the Excel workbook format, directly on disk instead of driving a live Excel workbook. This way of working is described as headless, since no spreadsheet application has to be open. The skill is intended for managed-agent sessions with no open Office app.